The stdio transport is the channel most commonly used when someone first develops a Model Context Protocol (MCP) server or client. A transport is the communication channel that carries MCP's JSON messages between client and server, and the stdio variety carries them over standard input and output streams. It works only with both programs on one machine.